**Which request settings can Claude Opus 5.6 reject?**

Not every option that a developer can put in a request is safe to send to `claude-opus-5-6`. Certain settings can bring back a 400 error instead of a response from Claude Opus 5.6. Before sending traffic to this model, it helps to ask three questions about the code: does it force the model to use a tool, does it write the start of the model's answer in advance, and does it set options that control sampling? Those correspond to forced tool use, prefill, and sampling parameters, the named examples of settings that can trigger the error.